**The `plugin` matcher field in Claude Code mods**

`plugin` is the matcher field that lets a Claude Code mod hook another mod's controls, panes, or row above the prompt. A matcher is the filter object passed as the second argument to `on`. The field's value is the other mod's name without its marketplace, or `'*'` to cover every mod. The form `{ plugin: '*' }` requires Claude Code v2.1.323 or later. With `hook` as the handler function, the JavaScript is:

```javascript
on('ui.press', { plugin: 'other-mod' }, hook)
on('ui.render', { plugin: '*' }, hook)
```